`POST /v1/user_profiles/{id}/unlink` is the Claude API's unlink endpoint for Linked billing, in the Claude Platform OAuth beta. You send your app's client ID in `oauth_app_id`. The call ends the same connections as an `auth.claude.com` revocation request sent with `user_profile_id`, namely every connection of your app on that user profile. The response contains `revoked_connection_ids`, and that list is empty when no connection was active.